**Two beekeeping apps, two answers about agent memory**

Two friends each build an agent that keeps notes about hive inspections between sessions. One just wants the notes to work. The other wants to adjust the way they are synchronized. They ask whether they can share one setup.

Both are running self-hosted workers for Claude Managed Agents, which is in beta on the Claude API and Claude Platform on AWS (header `managed-agents-2026-04-01`), and both need memory stores, the feature that holds an agent's memory files. Every ready-made worker supports memory stores, but the level of control differs:

- The `ant` CLI worker supports them with default sync settings.
- The SDK workers for Python, TypeScript, and Go support them with configurable sync.

The first friend can stay on the CLI worker. The second needs an SDK worker, and a shared setup that satisfies both would have to use one as well.